Eight canonical MIME type values, one of them `other`, crossed with whether an artifact is shared or private: these two dimensions make up the small finite cube into which artifacts fall in the Claude platform's organization Analytics API. Because the cube is small and finite, the API returns every bucket that is not empty instead of ranking or paginating the results. Each bucket's activity for a day arrives as an `AnalyticsArtifactActivity` object.